A furniture retailer's software supplier is moving part of its Claude traffic to Amazon Bedrock and is also prototyping with Claude Managed Agents. Its shared client wrapper marks which retailer a call is for by adding a header, and the developer assumes the wrapper can be reused unchanged.

That header, `anthropic-user-profile-id`, is how the Claude API receives a user profile ID, the `uprof_` value standing for one end customer. The two new paths behave differently:

- On Amazon Bedrock, the ID belongs in the request body instead of the header, so the wrapper needs a separate branch.
- Claude Managed Agents sessions ignore user profile IDs, so sending one there attributes nothing.

A cloud platform also determines which organization holds the user profiles, which is worth settling before creating the first one for that traffic.